Tom builds internal tools at an insurance firm that runs Claude Code through Microsoft Foundry. He has two Microsoft work accounts and can't remember which one he used when Claude Code asked him to sign in last week.

His firm uses in-app Entra ID sign-in, which means Claude Code signs developers in to Microsoft Entra ID itself. To check, Tom runs `/status` in Claude Code and finds the **Microsoft Foundry sign-in** row. When he's signed in, the row shows `signed in` and `login.microsoftonline.com`. It also shows his Microsoft Entra ID account, but only if Microsoft's access token names the account. If the token doesn't name it, the row still confirms the sign-in and the host, but it won't tell him which of the two accounts he used.